The `multiagent` argument of `client.beta.agents.create(...)` in the Python SDK turns a Claude Managed Agents (beta) agent into a coordinator. With type `multiagent_20261001`, `subagents` enabled with a `self` entry, and `workflows` enabled, the agent can delegate to copies of itself. It is passed next to `name`, `description`, `model`, `system` and `tools`.

```python
agent = client.beta.agents.create(
    name="Research assistant",
    description="Researches a question end to end.",
    model="claude-opus-5-6",
    system="Delegate each independent sub-question to a copy of yourself. When a request needs dozens of sources read, start a workflow run.",
    tools=[{"type": "agent_toolset_20260401",
            "default_config": {"permission_policy": {"type": "auto"}},
            "configs": [{"name": n, "enabled": True} for n in ("web_fetch", "web_search")]}],
    multiagent={"type": "multiagent_20261001",
                "subagents": {"type": "enabled", "predefined_agents": [{"type": "self"}]},
                "workflows": {"type": "enabled"}},
)
```